A systems administrator at a logistics company activates her admin role only when she needs it. She does so, opens the Integrated apps page in the Microsoft 365 Admin Center, and tries to roll out Claude for Word. The deployment fails even though her role shows as active.

The cause is Microsoft Entra Privileged Identity Management (PIM), which her company uses for admin roles. The Integrated apps page does not recognize roles activated through PIM, so deploying the Claude for Word add-in fails. This is a known Microsoft issue, tracking ID 11126536. The workaround is to deploy from an admin account that has the required role assigned as permanently active rather than PIM-eligible. Individual users can still install the add-in themselves in the meantime.